**Auto mode's classifier and three of Claude's own actions**

Auto mode in the Claude tab of Claude Desktop on 3P (third-party deployments), on macOS and Linux, has the safety classifier rather than a prompt decide whether three of Claude's own actions go ahead. The actions are saving a skill, opening a folder by its path, and creating, changing or deleting a scheduled task. A scheduled run still asks before it creates, changes or deletes a scheduled task. The organization's `"ask"` and `"blocked"` policies continue to apply.